Having read the lyrics file that Claude asked for, the developer of a choir songbook app was unsure where to put the text. Her first idea was to start a fresh request with the lyrics pasted into the prompt.

The Claude API's text editor tool (`text_editor_20250728`, named `str_replace_based_edit_tool`) has a defined return path. Claude asks to see a file or directory through a `view` command in a `tool_use` content block of the Messages API response. The application runs the command and continues the same conversation with a new message. That message has the role `user`, even though the app composes it, and it contains a `tool_result` content block, the block that carries a tool's output back to Claude.

For the songbook, the block holds the lyrics, or the listing when the path was a directory. With `max_characters` set (`text_editor_20250728` or later), the app truncates file contents first.